**Is that suggestion an ad?**

Rashid runs a small bakery and has grown wary of recommendations online. When he asked Claude for help putting together a family dinner, Claude brought up Instacart without being told to, and his first thought was that somebody had paid for the mention.

Nobody had. Instacart appeared because Rashid had connected it to Claude earlier and his request matched what the app does. Claude can suggest a connected app, meaning an outside app a person has linked, whenever it fits the conversation, and Claude takes no payment to recommend any of them. Sponsored rankings, paid placements and advertising are all absent. If Rashid would rather plan this dinner without the app, he can click the "+" in the lower left of the chat, hover over Connectors, and toggle Instacart off for that conversation.